**Project log: one Claude API workload through the seven stages**

An engineer speeding up a document-tagging job on the Claude API kept these notes while running a measured search, the staged comparison of many latency changes on an eval.

**Stage 1.** Agreed the plan: levers in, levers out with reasons, budget, cost limit.

**Stage 2.** Ran the baseline, meaning the current setup. Wrote down five decision rules, then priced the plan and held back the money for the final re-run.

**Stage 3.** Measured caching before anything else. After that, swept model, effort and thinking together instead of tuning them one after another. Every mix of the three is logged as a "configuration".

**Stage 4.** Measured each remaining change once. Then switched sets of them on together, on the best configurations only.

**Stage 5.** Picked two results. Result A is the best setup that costs no more than today's. Result B is the best setup inside the cost limit per task.

**Stage 6.** Took out each kept change, once apiece, and noted what the removal cost in speed. That gives every change its share of the improvement.

**Stage 7.** Re-ran A and B in a fresh pass.

**Note on the write-up.** A teammate asked for the stage 4 timings to go in the summary as the headline. They don't: the reported numbers are the ones from the stage 7 fresh pass, and the product owner decides from those. The tagging job was the only workload covered. The stages apply per workload, so the team's chat endpoint would go through them separately.